A procurement manager named Devon has supplier quotes scattered across six emails. He wants the prices in his comparison spreadsheet and asks Claude in Excel to gather them from his inbox, while Outlook shows an unrelated newsletter.

Claude for Outlook and Claude for Excel can coordinate through working across Microsoft 365 apps, and pulling figures from an email thread into an open Excel model is one of its uses. On the Outlook side, though, Claude can read from and write to only the email or event that is currently open. Other messages are outside its reach during a cross-app task.

Devon opens the first quote in Outlook, keeps the workbook open with both add-ins active and "Let Claude work across files" on, and asks for the figures. He then opens the next email himself and repeats. The feature needs a paid Claude plan and direct Claude account sign-in.